Consistent results on four tasks, namely generating questions, checking the quality of generated questions, grading and giving feedback, were one reason an education nonprofit selected Claude over other large language models. The second reason was Anthropic's focus on safety and responsible AI. That account comes from Sravana Chandra, AI Lead at Pratham, which evaluated multiple models before picking Claude for its practice assessment system, the Anytime Testing Machine.